**Q: I need to freeze everything in my Claude project for a day. Does one button stop it all?**

Nearly. In Projects (public beta on Pro, Max, Ultra, Team, and Enterprise plans), click **Pause** in **Project settings > Advanced**. It interrupts the project conversation and every running cloud thread, and it blocks new threads, scheduled task runs, and messages until you resume.

A thread running on your computer is the exception and keeps running. To stop it, click the laptop icon in its header and select **Disconnect**.

When you're ready, click **Resume** in the same place or on the banner that replaces the project's message box. A paused thread then continues when you send it a message.